**Q: One of our apps is sending Sentry far too much. Can I switch off or throttle the key it reports with, through the API?**

Yes, by updating its client key. Sentry's client keys, also called DSNs, are listed or created at `/api/0/projects/{org}/{project}/keys/`. The sentry-api skill's reference in Anthropic's claude-tag-plugins repository notes that each key has `dsn.public`, `dsn.secret` and `rateLimit`.

A single key is at `/api/0/projects/{org}/{project}/keys/{key_id}/`, which accepts GET, PUT and DELETE. The PUT body has this shape:

```
{"isActive":bool,"rateLimit":{"count","window"}}
```

`isActive` is a boolean for whether the key is active, and `rateLimit` takes a `count` and a `window`.